An esports league's agent updates tournament brackets through a connected MCP server, with each change set to need an organizer's go-ahead. The client already answers calls to the league's own functions, but nobody is ever prompted about bracket changes, and those calls keep waiting.

Claude Managed Agents (beta) reports these calls under different event types. Custom tools arrive as `agent.custom_tool_use`, while built-in tools arrive as `agent.tool_use` and MCP tools as `agent.mcp_tool_use`. When built-in or MCP tools ask for confirmation, the client needs a branch that answers each of those two events whose `evaluated_permission` is `ask`.

That branch should make a real decision, for example by showing the call to an organizer and allowing or denying it accordingly. A branch that allows every call makes the `always_ask` permission policy behave like `always_allow`.